**Code review: enabling the advisor tool in a Python coding agent**

The pull request adds the Claude API advisor tool (beta), through which an executor model consults a stronger advisor model mid-generation. It uses the Anthropic Python SDK:

```python
response = client.beta.messages.create(
    model="claude-sonnet-5",
    max_tokens=16000,
    betas=["advisor-tool-2026-03-01"],
    tools=[
        {
            "type": "advisor_20260301",
            "name": "advisor",
            "model": "claude-opus-5-6",
        }
    ],
    messages=[{"role": "user", "content": task}],
)
```

**Model roles: approved.** The top-level `model`, `claude-sonnet-5`, is the executor. The `model` inside the tool, `claude-opus-5-6`, is the advisor. The beta header and the tool type are both correct.

**Planned advisor handler: please drop it.** The description proposes code that intercepts the advisor call, queries the second model and sends the answer back. None of that is needed, because the consultation completes inside one `/v1/messages` request without further round trips from us. The case that does need code is a turn that pauses mid-call, which we resume with a follow-up request.

**Planned logging of the executor's question: there is nothing to log.** The executor decides when to call the advisor, as with any other tool, and emits a `server_tool_use` block with `name: "advisor"` and an empty `input`. That block signals timing only, and the server supplies the context.

**Reuse in Managed Agents: needs separate configuration.** A `tools` entry of type `advisor_20260301` is the Messages API form. For Managed Agents, `advisor` is set in the agent's `multiagent` block, where `max_uses` and `max_tokens` options do not exist.